At a three-person startup that summarizes podcast transcripts with the Claude API, the founder has put a reminder in her calendar: "Email Anthropic to request the next level of access." She assumes someone must approve each step up, and she has already drafted the message.

She can delete the reminder. A Claude API organization has a usage tier, the level that sets its rate limit and its monthly spend limit, and that tier increases automatically. As the organization reaches certain thresholds while using the API, it moves upward from Tier 1 to Tier 4. The founder can watch the change happen by looking at Settings > Limits, where the current tier appears. A message to Anthropic becomes relevant if the startup wants custom rate limits, and that request goes to the Sales team.